A Claude plugin is a group of files that teaches Claude how to do a specific job, and its skills are the knowledge and workflows inside it. Those skills are not confined to the place where the plugin was built. They work across Claude, which means a person can use them in conversations, in tasks, and in Claude Code. A finance plugin containing a `/monthly-close` skill, for example, offers that skill in all three of these places. Plugins are available on paid Claude plans.